The TRES Finance Asset Balances report includes key columns such as Amount (T), Fiat Value ($), Unit Price ($), Cost Basis ($), Unrealized Gain ($), Balance State, Reconciliation Status and Is Verified. The TRES Finance report catalog lists its uses as portfolio overview, wallet audits, cost basis review, staking position checks done by filtering Balance State, and unverified token cleanup. With Time Capsule, the option that reconstructs balances at a past date, it also supports historical balance lookup.